# Checklist: is this inventory of Claude Enterprise groups complete?

Run through these checks before trusting a list of groups and custom roles pulled from the Admin API for a company with several organizations under one parent organization.

- [ ] **The key reaches far enough.** An Enterprise Admin API key for a single organization can carry the group scopes, `read:rbac_groups` and `write:rbac_groups`, but its view ends at the groups available to that organization. A company-wide inventory calls for a key that works across all organizations, which reaches every group.

- [ ] **Shared groups are counted once.** Groups span the parent organization and all organizations below it, so lists gathered with several single-organization keys can overlap.

- [ ] **The cursor was followed to the end.** `GET /v1/organizations/rbac_groups` and `GET /v1/organizations/rbac_roles` return an opaque `next_page` value. Send it back untouched as `page`, and finish only when it is `null`.

- [ ] **Member paging code was not reused.** `before_id`, `after_id`, `first_id`, `last_id` and `has_more` belong to the ID-based scheme of the organization's member and invite lists. Group and custom-role lists do not page that way.

- [ ] **`--limit` was read correctly.** In the `ant` command-line tool, this flag sets the page size when listing groups or roles. When the same inventory lists the organization's members or invites, the flag caps the total, so a small value cuts those results short.

- [ ] **Role lookups that returned 404 were examined.** Custom roles live in a catalog per organization. Fetching one that belongs to another organization under the same parent gives a 404 for your key, even though a group you can see is shared with that organization.